**Q: I'm new to cash forecasting. What does the forecast from the cash-flow-snapshot skill actually look like?**

As shown in its worked example, Step 4 of the cash-flow-snapshot skill in Anthropic's Small Business plugin produces a 30/60/90-day forecast. It is divided into three windows: 0–30, 31–60 and 61–90 days. Each window lists expected inflows, expected outflows, the net, and a low and a high figure. In the example's sample data, the 31–60 day window has USD 6,000 of expected inflows, USD 3,680 of expected outflows and a net of +USD 2,320, with a low of +USD 1,670 and a high of +USD 2,970. The 61–90 day window has no inflows or outflows, so its low and high columns show dashes.